The leader of a university investment club needs a shortlist of Indonesian stocks for next week's meeting. Members also want to discuss whether prices show seasonal patterns and what the charts suggest. Three features of the Invezgo connector for Claude match those needs: a stock screener, price seasonality and technical indicator charts. The screener serves to narrow down the stocks listed on the Indonesia Stock Exchange, seasonality addresses the question about recurring patterns, and the indicator charts give members something to debate. All three appear under market data in the connector's Claude marketplace listing, and the leader reaches them by asking Claude in English or Bahasa Indonesia. The tools are read-only. They become available after an OAuth sign-in with an Invezgo account that has an active ADVANCE, PRIME, MAX or ELITE plan.